Claude for M365 reads only one storage store at a time, so bringing back pre-update chats on Windows hides the chats made since the update for as long as the older data is active. The change is reversible because the current folders are renamed, not overwritten, and the older ones are copied, not altered. Reversing it pulls those copies out of the add-in, including work the user added to them. An IT administrator performs this swap, known as restoring the earlier store, in PowerShell on the affected PC while signed in as the user.